# Worked example: three reports from a mixed-version Claude Desktop fleet

An IT team runs Claude Desktop on 3P with the Claude API as the inference provider. Users sign in with Claude Console, and the managed profile lists approved organizations in `forceLoginOrgUUID`. Three reports arrive over the course of a rollout, and the app version explains each one.

**Priya's notice.** Her app says "Your Claude Console sign-in will stop working after a future update". Versions from 4.23118.0 up to, but not including, 5.11492.0 show this to a user whose selected Console organization is missing from `forceLoginOrgUUID`. An update alone won't cut her off. That happens only if `enforceConsoleSignInOrgList` is `true`.

**Marek's new sign-in.** The team later updates all devices and turns `enforceConsoleSignInOrgList` on, and Marek has to sign in again. He first signed in on a version before 3.1623.0, which created a personal API key, and his device was still using that key.

**Lena's command that never ran.** On 19.28495.1 or later, her scheduled task in **Manual** mode skipped a shell command without asking her. On these versions, a Manual mode session in the Claude tab has the Claude API review Claude's shell commands and the sub-agents that Claude starts. Scheduled task runs are included, as are chats with advanced file analysis on. A command that the review flags doesn't run, and nobody is asked to approve it.

The team had set `autoModeEnabled` (**Allow Auto mode**) to `false`, but the review applies regardless, and no Claude Desktop setting disables it. Each request of such a session describes the session, including details such as folder paths and a user name.